**Can I get an answer even when the fallback credit token is rejected?**

*My support chatbot retries refusals on another Claude model. I'd much rather pay the regular rate than show users an error because the discount token didn't work. Is there a switch?*

There is: best-effort mode. A plain string in `fallback_credit_token` produces a 400 error if the token fails. Pass an object with `mode` set to `best_effort`, and the retry is served at the normal price in that case. In the Python SDK, with the Messages API beta for fallback credit enabled on both requests:

```python
response = client.beta.messages.create(
    model="claude-opus-4-8",
    max_tokens=1024,
    cache_control={"type": "ephemeral"},
    messages=messages,
    fallback_credit_token={"token": token, "mode": "best_effort"},
    betas=["fallback-credit-2026-07-01"],
)
```

Here `token` is `stop_details.fallback_credit_token` from the refused response, and `messages` is the conversation that was refused.